`.webSearch` and `.webFetch` are server tools, meaning tools run on Anthropic's infrastructure, in the beta Claude for Foundation Models Swift package. Both take two optional settings. The `domains` filter is either `.allowing([...])` or `.blocking([...])`. The other setting is `maxUses`, as in `.webSearch(maxUses: 5)`. The tools are listed in the `serverTools:` argument of `ClaudeLanguageModel`.